# Troubleshooting: a scheduled Claude Code job waits on a permission request

**Symptom.** A scheduled job that runs Claude Code non-interactively (`claude -p`) stalls when Claude makes a call that needs approval, and nobody is around to respond.

**Likely cause.** The run has a permission host, which is the component that answers permission requests. It is either an Agent SDK app with a `canUseTool` callback or an MCP tool supplied through `--permission-prompt-tool`. Unless you pass `--permission-prompts none` or use the `permissions.denyInsteadOfPrompting` setting, the run waits for that host to answer each request.

**Fix.** Tell Claude Code that prompts can't be answered:

```bash
claude -p "Update the dependency pins and run the tests" --permission-mode auto --permission-prompts none
```

This command performs the task unattended in auto mode.

**What changes afterward.** Claude Code no longer asks the host in these cases:

* For a permission prompt, your permission rules and permission mode are evaluated first. If the call still needs approval, it is denied unless a `PermissionRequest` hook allows it.
* Tools that depend on an answer, such as `AskUserQuestion`, are removed from the run.
* An MCP elicitation request is cancelled unless an `Elicitation` hook answers it.

**If the wait returns on the next run.** The flag covers a single run, so a later invocation that omits it waits on the host again. Either add the flag to every command or set `permissions.denyInsteadOfPrompting` to `true` in your user or managed settings, which denies calls that would wait on a permission prompt in later runs as well.